An `unavailable` cache miss reason from Claude API cache diagnostics, which signals that no diagnostic comparison was produced, calls for two steps. First, keep the prompt-affecting request parameters constant for the lifetime of the cached conversation: `tool_choice`, `thinking`, `context_management`, `output_config`, `output_format` and the active `anthropic-beta` headers. Second, if the result persists, apply the manual troubleshooting checks for common prompt caching issues.